**Q: I believe the Zoom Video SDK for Web lets a presenter pause a screen share and pick it up again, instead of ending it and starting over. Is that correct?**

Yes. The screen-share guide in the partner-built Zoom plugin lists pausing, resuming and stopping as three separate methods on the media stream, the object that `client.getMediaStream()` returns. All three apply to your outgoing share, the one begun with `startShareScreen`.

```javascript
// Pause
await stream.pauseShareScreen();

// Resume
await stream.resumeShareScreen();

// Stop
await stream.stopShareScreen();
```

A pause button in a presenter's toolbar would call `pauseShareScreen()` and later `resumeShareScreen()`, while an end-sharing button would call `stopShareScreen()`. The guide awaits each call and passes no arguments to any of them.